On the Claude API's Build tier, Claude Haiku 5.5 accepts 10,000 requests each minute, twice the 5,000 allowed for Claude Haiku 4.5. The gap is 4,000 versus 1,000 on Start and 13,000 versus 10,000 on Scale. The higher figures also apply to Claude Fable 5.2, Fable 5.1/5, Opus 5.6/5.5, and Sonnet 5.6/5.5. The lower figures also apply to Claude Opus 5, Opus 4.x, Sonnet 5, and Sonnet 4.6. This measure is the RPM limit, short for requests per minute.